`cache_control` placed at the top level of a request is rejected with a 400 by Amazon Bedrock's `bedrock-runtime` endpoint. This holds even though automatic prompt caching is GA on Bedrock overall. The limit matters for Claude Fable 5.2 and Claude Mythos 5.2 because Bedrock serves them on `bedrock-runtime` and on no other endpoint. A Bedrock request to either model should leave out the top-level field and mark explicit cache breakpoints instead.